**Q: I figured refreshing our battlecards once a year would satisfy the competitive-brief skill's advice. Is that often enough?**

No. The maintenance guidance in the competitive-brief skill, from Anthropic's marketing plugin, says to review and update a battlecard quarterly at minimum. It also says to update the card immediately after major competitor announcements, without waiting for the next scheduled review. Two further practices round out the guidance: incorporating win/loss feedback from the sales team, and tracking which objection-handling responses are most effective. Those responses are the prepared replies to prospect statements such as "[Competitor] is cheaper". The header of this one-page sales and marketing reference also shows a last updated date.